**Lunch-break question: user returns after a pause, types a message. Cold start, or still snappy?**

With the 1-hour prompt cache setting, Anthropic's measurements found the turn after a pause kept its warm-cache latency, meaning the response time of a request whose prompt prefix is read from the cache. The result came from a 20-issue triage job with pauses inserted before turns, run on Claude Sonnet 5 and Claude Opus 5 on August 23, 2026. The latency finding was reported for those two models and for the 1-hour duration. If response time after a break matters to your product, that counts in favor of the 1-hour setting alongside the cost comparison.